`PlatformException` handling is what the Zoom plugin's Flutter setup guide recommends when the Zoom Video SDK's initialization call fails without a clear error string. The call in question is `initSdk`:

```dart
await zoom.initSdk(InitConfig(
  domain: 'zoom.us',
  enableLog: true,
));
```

Here `zoom` is a `ZoomVideoSdk()` instance. The guide advises wrapping that call in `PlatformException` handling and surfacing three values in the app's UI logs: `code`, `message` and `details`.